**Which tool calls get rejected once async tools are on?**

*Experienced with Claude Managed Agents, new to scripts. I'd like the failure cases up front.*

Start from the access rule of async tools (beta, header `managed-agents-2026-04-01`): a script reaches files, the network, and credentials only through calls. Three kinds of call fail:

- **A call outside a script.** If the agent calls one of its tools directly, the call doesn't run and has no event, and the agent gets an error.
- **A call to a missing tool.** The outcome is the same when the agent or a script calls a tool that the session doesn't have, such as one that you removed.
- **A call to an unusable MCP server.** A call to a tool of an MCP server that the API couldn't use fails too, but it can have events.